Autonomous-session reauthentication is a Claude Managed Agents rule on Claude Platform on AWS. A session there may run autonomously, meaning with no user events, for up to 6 hours. Once that limit is reached, the session needs reauthentication before it continues. The developer reauthenticates it by sending any user-role event to the session. This rule is one of three ways in which sessions and self-hosted workers on Claude Platform on AWS differ from first-party Claude Managed Agents.